Brevity in a tool's `description` field, the plain text that explains the tool in a Claude API request, leaves Claude with many open questions about behavior and usage. The definition below has a one-line description and a `ticker` property with nothing but a type. A good version explains what the tool does, when to use it, what data it returns, and what `ticker` means.

```json
{
  "name": "get_stock_price",
  "description": "Gets the stock price for a ticker.",
  "input_schema": {
    "type": "object",
    "properties": {
      "ticker": {
        "type": "string"
      }
    },
    "required": ["ticker"]
  }
}
```